# Questions about the Resource check in Enterprise Managed Auth

Enterprise Managed Auth lets Claude Team and Enterprise organizations auto-connect users to an MCP connector. Claude posts an identity assertion (a signed JWT) to the developer's token endpoint, and Resource is the last of ten checks run there, after Issuer, Keys, Signature, Type, Audience, Client, Subject, Time and Replay.

**What gets compared?**
Two inputs: the `resource` claim inside the assertion and the `resource` parameter on the request, defined by RFC 8707.

**What must the claim match?**
Each of its values has to be a full match for the `resource` that one of your MCP servers publishes. Staging servers are included. Expect multiple values at times, since an identity provider can send an array. It can also send text that an administrator entered, which is why you should publish your `resource` in setup documentation and alert administrators before enforcing the claim.

**What must the parameter match, and which server gets the token?**

| Claim | Parameter | Parameter must match | Token issued for |
| - | - | - | - |
| Present | Present | A server the claim names | The parameter's server only |
| Absent | Present | Any of your servers | The parameter's server only |
| Present | Absent | Nothing to compare | A server the claim names |

A request that has no claim and no parameter passes.

**How strict is a full match?**
Three differences are ignored: a trailing slash, upper or lower case in the host, and a default port. `https://MCP.example.com/` therefore matches a published `https://mcp.example.com`.

**Which error goes back?**
Return `invalid_target` when the parameter fails. A claim value that matches none of your servers is one of the other failures, all of which get `invalid_grant`.